**What do I need to build my own computer use setup?**

*I'm new to this. If I want Claude to operate a desktop on my own infrastructure, which pieces do I have to build, and is there something working I can look at first?*

A custom environment for the computer use tool has four parts:

1. A virtualized or containerized environment suitable for computer use with Claude.
2. Your implementation of the tool's actions.
3. An agent loop that talks to the Claude API and runs the `tool_use` results through those implementations.
4. An API or UI where a user gives the input that starts the loop.

For a working example, see the reference implementation, `computer-use-demo` in the `anthropics/claude-quickstarts` GitHub repository. It is meant for getting started and includes every component needed to have Claude use a computer.